**Anthropic Go SDK: how to tell whether a request field was set?**

Call `param.IsOmitted(any)`. It confirms the presence of any request field tagged `omitzero`, the tag that keeps an unset value out of the serialized request. That group includes `param.Opt[T]` optionals, maps, slices, string enums and structs other than `time.Time`.

The function also works on unions, which are request structs with one `Of`-prefixed field per variant. Pass it a variant field to learn whether that variant is set:

```go
tool := anthropic.ToolUnionParam{OfTool: &toolParam} // toolParam is an anthropic.ToolParam

if !param.IsOmitted(tool.OfTool) {
	// the OfTool variant is set
}
```

The `param` package is imported from `github.com/anthropics/anthropic-sdk-go/v2/packages/param`.